# Summary File or Case Memo: A Comparison

Each semester folder in the `handoffs/` directory of the `legal-clinic` plugin (Claude for Law School Clinics, in Anthropic's claude-for-legal repository) contains two kinds of file. Both concern the passing of cases from departing students to incoming ones, but they differ in scope, number and name.

| | Summary | Case handoff memo |
|---|---|---|
| File name | `_summary.md` | `[case-id].md` |
| Number per semester folder | One | One per active case |
| Scope | Across cases | A single case |
| Purpose | Shows what transitions, and from whom to whom | Briefs the student who inherits the case |

The summary always has the same name. A memo's name varies, because it is the case's case_id, taken from `deadlines.yaml` or the intake record so that it matches the other files for that case.

Case-level detail goes in the memo. It includes a case summary covering facts, practice area and current posture. It names the outgoing student and describes the relationship built with the client where that is relevant. It lists pending deadlines, open issues or pending decisions, and the communications history, and it points to the case files for documents drafted or filed to date. It also says what the incoming student needs to know or do first and carries any flags from the professor.

Two parts of the memo are drawn from other plugin files: `deadlines.yaml` supplies the pending deadlines, and `client-comms/[case-id]/log.md` supplies the communications history.